**Which compliance event tells me someone added a new plugin or a new version of one?**

Use `claude_plugin_version_created` in the Compliance API activity feed (`GET /v1/compliance/activities`). It records that a new version of a plugin was created, and it includes these fields:

- `plugin_id`: the plugin that gained a version.
- `plugin_version_id`: the new version.
- `marketplace_id`: a marketplace identifier string.
- `is_initial_version`: a boolean saying whether this version also created the plugin.
- `origin`: how the version came to exist, one of `library_publish`, `marketplace_sync`, `unspecified` or `upload`.

The activity covers first versions and later ones alike. A value of `true` for `is_initial_version` marks a brand-new plugin, while `false` marks a further version of an existing plugin.